Efficiency and quality of agent output are the stated goals of a set of optimizations that Anthropic includes in its managed agent product. A developer asking whether prompt caching or compaction is supported there gets a yes on both counts: each is built in, together with other performance optimizations. The component that supports them is the pre-built, configurable harness of Claude Managed Agents, which is in beta.